Anthropic's financial services guide to building autonomous AI agents gives implementation timelines for three risk categories. A low-risk internal agent, such as a research assistant or back-office automation, takes 4-5 months. A medium-risk customer-facing agent, such as a service chatbot or account opening, takes 6-9 months. A high-risk trading or advisory agent, such as portfolio management or trade execution, takes 9-12 months. The guide suggests categorizing a use case this way as the starting point for scoping it.